**My understanding is that `config.txt` is the only configuration format in the Zoom plugin's Meeting SDK Linux reference. Is that so?**

No. The reference, part of the partner-built Zoom plugin in anthropics/knowledge-work-plugins, also gives a `config.json` format as an alternative. It has seven keys. Four match names in `config.txt`: `meeting_number`, `token`, `meeting_password` and `recording_token`. The other three are `remote_url`, which holds an auth endpoint, and the flags `useJWTTokenFromWebService` and `useRecordingTokenFromWebService`. Both flags are written as strings such as "false", in quotes, and not as bare JSON booleans. The values shown here are placeholders.

```json
{
  "meeting_number": "1234567890",
  "token": "YOUR_JWT_TOKEN",
  "meeting_password": "abc123",
  "recording_token": "",
  "remote_url": "https://your-auth-endpoint.com",
  "useJWTTokenFromWebService": "false",
  "useRecordingTokenFromWebService": "false"
}
```